With file creation in the Claude app, Claude can look up real market data online and build it directly into a working spreadsheet model. Take a property owner choosing between a short-term and a long-term rental listing: Claude finds current rental rates, occupancy trends and local regulations, then creates a multi-sheet model that uses those real numbers in its calculations. Changing any input makes all the formulas update automatically. The owner receives the research and the analysis in one go.